**Could the agent clobber the original I attached?**

*Slightly paranoid question. I'm giving a Claude Managed Agents session a config file to clean up. Might it overwrite the mounted copy? And does it start in the folder where that file lives?*

The answer to both is no. Anything attached as a `type: "file"` resource is mounted read-only, so the agent cannot save over it. Its cleaned-up version has to go to a new path. As for the starting point, the working directory defaults to `/workspace`, while file resources live under `/mnt/session/uploads/`, which is why prompts should give the full path. If you want the modified file back from a cloud environment, ask the agent to write it into `/mnt/session/outputs/`, the directory that the Files API captures.